**Q: List of upload-specific error codes for Claude's `/v1/files`? I'm guessing a full quota gets its own status code.**

It doesn't get one. Each of the five codes specific to the Claude API's Upload File method (`POST /v1/files`, beta Files API) arrives with HTTP status 400:

- `claude_code_key_creator_not_member`
- `cmek_key_disabled`
- `cmek_key_network_blocked`
- `organization_on_hold`
- `storage_quota_exceeded`

So `storage_quota_exceeded` looks the same as the other four at the status level. To distinguish them, read the value of `error.details.error_code` from the response body. Besides these five, the endpoint may return the general HTTP errors that apply to any Claude API method.